Cowork in the cloud leaves local folders on the user's computer. When a Claude Cowork task needs a file in the cloud, Claude fetches a copy of just that file. Deleting the session also deletes the copies that Claude fetched, per Anthropic's data retention practices. Whether conversations are used to improve Claude follows the "Help improve our AI models" setting in Settings > Privacy.